The gateway provider in Claude Desktop on 3P is the option for an organization that already operates an LLM proxy, and it is used instead of configuring Google Cloud's Agent Platform (formerly Vertex AI) as the provider. The proxy holds the Google Cloud credentials, while the app authenticates only to the proxy. There is no per-device prerequisite. Per-user identity is handled at the organization's gateway.